**Q: `low` effort worked out for Opus in Anthropic's retail test. Safe to assume it does on Sonnet too?**

It depends on the starting point. In Anthropic's tau2-bench retail searches (September 6, 2026, with the Claude API skill's `hillclimb` command), the first search kept `low` effort for Claude Opus 5.

The second search began from Claude Sonnet 5 at default effort with prompt caching on: 79.5% at $0.062 USD per task. There, `low` scored 77.2%, under the 78.9% pass-rate floor (45 of 57 held-out tasks), and missed the 15% cost gate. The effort change, two prompt edits and both together saved only 10% to 14%. After about 19 evaluation runs and $120 USD, that search kept no change.